Chemistry tools take a long time to install, so a lab-notebook vendor baked them into a sandbox image of its own. Now the vendor wants agents to call a compound database while the real key stays out of the sandbox, and asks whether the homemade image has to change.

It does. In self-hosted Claude Managed Agents, keeping the key out relies on the egress gateway, `cma-egress`, a proxy that puts the real secret into requests while the sandbox holds a placeholder. With the gateway turned on, a sandbox image that you built yourself must start the worker through `cma-with-egress`.

The vendor updates its image so that the worker launches through `cma-with-egress`. It also adds the database's exact hostname to the server's `egress.allowed_hostnames` setting, because the gateway connects only to hosts on that list.